Numbers for the decision rules, prices for the plan and material for checking the eval all come from one early measurement when latency changes to a Claude API workload are compared. The eval check precedes every search, and the rules need noise figures before they can be completed. In a measured latency search, the step that serves all three needs is the doubled baseline run: the current setup alone, twice, side by side over identical tasks.